The author of a retail-stocks newsletter keeps valuation standards in a markdown file and wants a Python script that turns them into a finished Costco spreadsheet without supervision.

An outcome in Claude Managed Agents (beta) does this: the agent works toward a described result while a grader checks it against the rubric, here the markdown file. The script uploads the rubric through the Files API, creates a session, and sends `user.define_outcome`. The `agent` and `environment` objects must already exist, since both are created separately from the session.

```python
from pathlib import Path
from anthropic import Anthropic

client = Anthropic()

rubric = client.files.upload(file=Path("/tmp/rubric.md"))

session = client.beta.sessions.create(
    agent=agent.id,
    environment_id=environment.id,
    title="Financial analysis on Costco",
)

client.beta.sessions.events.send(
    session_id=session.id,
    events=[
        {
            "type": "user.define_outcome",
            "description": "Build a DCF model for Costco in .xlsx",
            "rubric": {"type": "file", "file_id": rubric.id},
            "max_iterations": 5,
        }
    ],
)
```

Work begins when the event is received. Setting `max_iterations` to 5 raises it from the default of 3, within the maximum of 20.